For a class project, graduate student Lena has been using a raw language model that only continues text. To get a summary, she writes a fake article opening and hopes the model completes it usefully. She wonders why Claude simply does what is asked.

A reference answer in the evaluation of the Claude Cookbook guide "Retrieval augmented generation" (July 2, 2024, the era of Claude 3 models) explained the difference. Pretrained large language models (LLMs) are trained on raw text for next-word prediction, so they need more prompt engineering, meaning careful crafting of the input, to be useful. Claude undergoes an additional stage of training called RLHF. Its purpose is to make Claude more helpful, honest and capable at various tasks, and better at following instructions directly.

With Claude, Lena can drop the fake opening and state the request plainly, such as asking for a three-sentence summary of her text.